**I assumed I'd have to fill in a description and a bunch of tags before the Claude API would let me make a memory store. What's the minimum I need to send?**

Only a `name`. The beta endpoint `POST /v1/memory_stores`, which creates a container for agent memories, takes three body parameters: `name` is required, while `description` and `metadata` are both optional. A body as small as `{"name": "x"}` is valid.

On the header side, `anthropic-version` and `anthropic-workspace-id` are listed as optional strings. The header to watch is `anthropic-beta`: because the endpoint is in beta, requests must send `agent-memory-2026-07-22` or `managed-agents-2026-04-01` in it.